**Q: Since Claude's responses come back as Pydantic objects, I figured I have to build Pydantic objects for request parameters too. Right?**

No, the two directions use different types in the Anthropic Python SDK. Nested request parameters are `TypedDict`s, Python's typed dictionaries, so you write them as dictionaries like `{"role": "user", "content": "Hello, Claude"}`. Responses are the Pydantic models, and they add helpers for tasks such as serializing back into JSON.

Because both sides are typed, your editor can offer auto-complete and documentation for requests as well as responses. VS Code users can go further by setting `python.analysis.typeCheckingMode` to `basic`, which makes type errors visible and helps catch bugs earlier.